`claude-3-haiku-20240307` was deprecated on February 19, 2026 and retired on April 20, 2026. Two other Claude 3-generation models were retired together on February 19, 2026: `claude-3-7-sonnet-20250219`, deprecated on October 28, 2025, and `claude-3-5-haiku-20241022`, deprecated on December 19, 2025. Retired means no longer available, so requests to these models fail on Anthropic-operated platforms such as the Claude API. Partner-operated platforms can have different dates.